**Q: I bounce between iTerm2 with tmux and VS Code, and my list of Claude Code skills has gotten long. Did version 2.1.121 bring anything handy for a setup like mine?**

Three changes in Claude Code 2.1.121 apply. The `/skills` command gained a type-to-filter search box, so you can find a skill in a long list without scrolling. The `/terminal-setup` command now enables iTerm2's "Applications in terminal may access clipboard" setting, which makes `/copy` work, including from tmux. In VS Code, the `/context` command now opens a native token usage dialog. To get the clipboard setting in iTerm2, run `/terminal-setup`.